**Is it safe to try `--use-anthropic-git-proxy` on my laptop under my normal login, just to see how it behaves?**

No. With that flag, which has Anthropic serve git for sessions, a Claude Code self-hosted runner deletes and replaces the global git config of the user it runs as. It does this at startup and again before each session, and it keeps no backup. Any login or credential helper you kept in that config is lost.

Settings written by `--configure-git`, the flag that has the runner write git config such as identity and commit signing, do survive. Run the runner as a dedicated user or in a container, never as your own user. Self-hosted environments are in public beta on Team and Enterprise plans.